Support tickets keep arriving at Nnamdi's design-feedback startup: a user tries to connect their company's Claude Console organization so that it pays for usage, and lands back in the app with an access denied error.

In linked billing (beta), only a user with the Admin or Billing role in the customer's Console organization can approve the link. Anyone else who tries is sent back to the app with that error. Nnamdi should build a handoff, such as a way to pass the request to an administrator. It is needed only once per customer, because one approval covers the whole organization. The link belongs to the organization rather than to the person who approved it, so it stays active if that person leaves the company.